**Q: Is managed identity the answer for every kind of Azure compute that needs the Claude API, Kubernetes included?**

Kubernetes is the exception. For Workload Identity Federation with the Claude API, the managed identity path covers five kinds of host: VMs, VM Scale Sets, App Service, Functions and Container Apps. On those, your code requests a JSON Web Token (JWT) for its assigned managed identity from the platform's local token endpoint. Microsoft Entra ID issues that JWT, and your code then exchanges it with Anthropic for a short-lived access token.

A workload on Azure Kubernetes Service (AKS) follows the other path and uses Entra Workload Identity to obtain its Entra token.